While prototyping a restaurant reservation bot, a developer sees Claude call the booking function without the required party size. His first fix is a patch that silently fills in a default of two guests.

The cause is probably upstream of that patch. On the Claude API, an invalid tool call, such as one missing required parameters, usually means there wasn't enough information for Claude to use the tool correctly. During development, the best approach is to expand the `description` values in the tool definitions and try the request again. A tool definition is what tells Claude about a function, so he replaces a terse "Books a table" with a fuller account of what the function does and what each required input, including party size, means. He then reruns the failing request.